A population-genetics researcher has a cohort of many unrelated volunteers and wants their inherited variants called together as a group instead of one sample at a time.

In nf-core/sarek this is joint germline calling. The reference in Anthropic's Bio-Research plugin gives the options for it:

```bash
--tools haplotypecaller --joint_germline
```

`haplotypecaller` selects GATK HaplotypeCaller, one of the pipeline's germline callers, and `--joint_germline` turns on joint calling for cohorts. The flag matters because `--joint_germline` defaults to false; leaving it out means joint calling is not enabled. The researcher adds these two options to an nf-core/sarek 3.7.1 run that also supplies the samplesheet with `--input`, an output folder with `--outdir` and a reference such as `--genome GRCh38`.